An independent developer plans to sell a small bug-tracking tool and would like to include a list of standard software weakness names in it. She wonders whether she may do that in a paid product and what she has to do in return. She has seen that the Claude Security plugin for Claude Code carries such data, so she reads its third-party notices.

Those notices reproduce the Terms of Use for the Common Weakness Enumeration (CWE). The terms say CWE is "free to use by any organization or individual for any research, development, and/or commercial purposes". The MITRE Corporation grants a non-exclusive, royalty-free license for research, development and commercial purposes, which covers commercial use like hers. One condition applies: any copy made for those purposes is authorized only if it reproduces MITRE's copyright designation and the license itself.